**Blind spots in enterprise security data: Vega's approach**

At most large enterprises, security data is scattered across dozens of tools and cloud environments. One remedy is to ingest all of it into a security information and event management (SIEM) platform. Anthropic's customer case study on Vega describes that remedy as often too complex and cost-prohibitive at enterprise scale. Security teams typically ingest only the fraction they can afford, and whatever falls outside that fraction becomes a blind spot.

A top-four global bank illustrates the cost. According to the case study, the bank had no visibility into Amazon VPC Flow Logs, AWS CloudTrail and Microsoft 365 telemetry, because bringing that data into a legacy SIEM would have cost an additional $6 million.

AI sharpened the tradeoff. Eli Rozen, Vega's Co-founder and CTO, put it this way: "AI agents are only as effective as the data they can access, and most security architectures are either too fragmented or too slow to support agentic cyber defense at scale."

Vega is a North American cybersecurity startup whose agentic cyber defense platform serves enterprises, among them Fortune 200 companies, global banks and leading healthcare providers. Its platform works directly on security data where that data lives, without ingestion or centralization. On that data it runs an agentic cyber defense loop with four parts: detection, triage, investigation and optimization. Claude is a reasoning engine behind the loop, and the case study lists the Claude Agent SDK as the product and AWS as the partner.

With Vega's Claude-powered platform, the case study reports, the bank gained the telemetry it previously couldn't afford.